A marketing agency is clearing out finished client work with a cleanup script that calls Anthropic's Compliance API. It sends far fewer than 600 requests a minute, but the removals keep failing with 429 and a one-second wait hint.

In the new projects experience, two deletes count against a separate delete budget for the parent organization, on top of the shared limit:

```text
DELETE /v1/compliance/apps/projects/{project_id}
DELETE /v1/compliance/apps/chats/files/{claude_file_id}
```

The first applies when the project is in the new projects experience, and the second applies to one of that project's files. Staying below the shared limit of 600 requests per minute for each parent organization doesn't prevent exhausting the delete budget.

A 429 from the delete budget carries `retry-after: 1`. That is only a minimum wait, so the script should wait at least a second and back off exponentially if the 429 repeats.